Owen writes product descriptions for an online furniture shop, using an internal tool that calls Claude on Amazon Bedrock. His requests are one long paragraph in which instructions, measurements and style wishes run together, and the drafts rarely match what he pictured.

He needs to learn how to write better prompts, and the Claude Academy course "Claude with Amazon Bedrock" has a "Prompt engineering" module for that. An introductory lesson named Prompt engineering is followed by four technique lessons: Being clear and direct, Being specific, Structure with XML tags and Providing examples.

The first two speak to Owen's vague wording. The XML tags lesson concerns giving a prompt structure, which his run-on paragraph lacks, and the last concerns including examples in a prompt. The module sits after Prompt evaluations in the course and closes with a quiz.